**What happens when the Slack plugin loads in Claude Code**

The Slack plugin sets up its own server connection in Claude Code. As the plugin loads, the Slack MCP server, which is Slack's hosted server for giving agents access to a workspace, is configured automatically. Claude Code users are then prompted to authenticate into their Slack workspace, and that sign-in takes place via OAuth.